`skills` in a Claude Code plugin manifest (`plugin.json`) takes a path or an array of paths to directories to scan for skills. Each directory either contains `<name>/SKILL.md` folders or is a single folder that holds `SKILL.md` directly, and `"."` names the plugin root. The field adds to the default `skills/` scan rather than replacing it.

```json
{
  "name": "deploy-tools",
  "skills": ["./extra-skills/"]
}
```